The operator's API credential in the openshell-policy design (`anthropics/claude-quickstarts`) comes from `ant auth login` or `ANTHROPIC_API_KEY`. It is held by `ant apply`, the demo, `agentpolicy stop` and `resume`, and the reviewer service, which needs it in `claude` mode and so that its circuit breaker can interrupt sessions. With it, these programs can create agents and sessions, run reviewer sessions, interrupt sessions and free the work items of refused sessions. It never reaches the sandbox host's dispatcher or any sandbox.